Getting the two chunks most relevant to a question, each with a cosine distance as its similarity score, is the last of five steps in the Python RAG (retrieval-augmented generation) example of "Building with the Claude API", a Claude Academy course. The loop below prints every distance and then the first 200 characters of the matching chunk's text. Those results come from passing the question's embedding and the number 2 to the vector store's `store.search`.

```python
results = store.search(user_embedding, 2)

for doc, distance in results:
    print(distance, "\n", doc["content"][0:200], "\n")
```